No separate dependency installation is needed to get Claude-based security review running in GitHub Actions, because the action takes care of all dependencies itself. Setup follows the README's Quick Start guide: a workflow file at `.github/workflows/security.yml` checks out the code and then includes this step.

```yaml
      - uses: anthropics/claude-code-security-review@main
        with:
          comment-pr: true
          claude-api-key: ${{ secrets.CLAUDE_API_KEY }}
```

That step runs the Claude Code Security Reviewer. It should review trusted PRs only, since it lacks hardening against prompt injection, and its README notes that the Claude Security plugin's GitHub Action is the recommended alternative.